**Q: I want my app to check when people are free in their Zoom calendars. What permission is that, and what else can it read?**

Under Zoom's classic OAuth scopes, "Query freebusy information for a set of calendars" belongs to `calendar:read` and `calendar:read:admin`. The Zoom plugin's reference in Anthropic's knowledge-work-plugins repository associates both scopes with the same 12 APIs.

Besides the freebusy query, those APIs get a specified calendar, get or list calendars in the user's own calendarList, get and list events, and list all instances of a recurring event. They also get and list ACL rules, get and list the authenticated user's calendar settings, and get the color definitions for calendars and events.